A request from a Rust program to the Claude API that meets a 5xx server error, a 429 Too Many Requests, a 409 Conflict or a 408 Request Timeout can be sent as many as three times: the first attempt plus two more. Timeouts and connection errors get the same treatment. This is the default retry behavior of the Anthropic Rust SDK, which is in beta.